After an office move, a facilities coordinator at a law firm needs to rearrange the line buttons on staff desk phones, and a contractor is writing the Zoom Phone integration to do it. The relevant endpoints are the Line Keys APIs. The contractor finds their granular OAuth scopes, the permission strings for each endpoint, in the partner-built Zoom plugin in the anthropics/knowledge-work-plugins repository.

All three endpoints use the `line_keys` resource:

```
phone:read:line_keys
phone:update:line_keys
phone:delete:line_keys
```

The `read` scope is for getting line key position and settings information. The `update` scope is for batch updating that position and settings information, and the `delete` scope is for deleting a line key setting. Each scope is listed three ways: with no suffix, with `:admin` and with `:master`. The batch update, for instance, appears as `phone:update:line_keys`, `phone:update:line_keys:admin` and `phone:update:line_keys:master`.